**A user typed a correction mid-task, and Claude replied that the tool result contained text pretending to be them. What happened?**

Claude Sonnet 5.5 mistook a real message for an attack. The model is trained to resist indirect prompt injection, which means malicious instructions hidden in tool results or other content it reads while working. A genuine user message can trip that defense when it's placed inside a `tool_result` block, or sent as a mid-conversation system message directly after a tool result.

In that situation the model can report that the tool output held text posing as the user, and then either ignore the message or ask the user to confirm it. The remedy on the Claude API is placement: send the user's words as a text block after the last `tool_result`, in the user message that carries those results.